Before retiring a session for good, a developer at a wedding-planning service saved its seating charts into an archive and is about to extract it straight into a working project folder.

Two checks come first for a `tar` copy of `/workspace` from a self-hosted Claude Managed Agents session. Review the copy's output and confirm that it printed no error. Then run `tar -tf` on the archive and verify that the listing contains the files you expect, such as the seating charts. Once both checks pass, unpack the archive in an empty folder, not in the project folder.

Finish this before archiving the session. Archiving can't be undone, and the session can lose its `/workspace` volume at the stack's next check, which can come at once.